The session organization's own key, meaning an API key from the organization that runs a Claude Managed Agents (beta) session, can keep working from `limited` sandbox code after the migration steps are done. Its calls should still leave the sandbox. When sandbox code uses such a credential, the agent's tool settings, approvals, and budget do not apply to the request. For the same reason, don't swap another organization's key for an API key or access token from the session's organization. Move the remaining calls out and remove the key as a separate job.